**Tracking user profile enforcement and webhook events from Go**

An organization webhook endpoint can accept the event `user_profile.program_status_updated`, which anthropic-sdk-go introduced on 2026-11-09 in 2.8.0. Org webhook endpoints themselves, together with enforcement events for user profiles, dated from 1.84.0 on 2026-10-20. Enforcement status, actions and a filter reached user profiles on 2026-10-21 in 2.1.0, and External Keys and Workspaces gained `user_profile_id` on 2026-10-26 in 2.4.0. The resource behind these changes is User Profiles, which Anthropic Go SDK 1.83.0 made generally available on 2026-10-20.